**User-level OAuth for the Zoom Team Chat API**

The anthropics/knowledge-work-plugins repository on GitHub includes a partner-built Zoom plugin, a Claude plugin for planning, building and debugging Zoom integrations. One of its Team Chat examples, `oauth-setup.md`, explains how to set up OAuth for the Zoom Team Chat API. That API performs user-level actions, and the setup ends with the app holding tokens for each user.

Three things must be in place before the flow can run. The app type is General App (OAuth). The redirect URL is the app's own callback URL, the address where the app receives the result of the authorization. The scopes, which are the permissions that the app asks for, are typically these two:

- `chat_message:write`
- `chat_channel:read`

The example calls this pair typical rather than fixed.

With those prerequisites met, the example reduces the flow to five steps. First, the app redirects the user to the Zoom authorize URL. Second, a `code` arrives at the app's redirect URL. Third, the app exchanges that `code` for two tokens, an `access_token` and a `refresh_token`. Fourth, it stores the tokens per user. Fifth, it refreshes the access token when that token expires.

The prerequisites and the steps line up with each other. The redirect URL is where the second step takes place, and per-user storage in the fourth step matches the user-level nature of the Team Chat API.